**Q: Say I make an edit that clashes with another setting in my AI governance profile. Does customize catch that, or just save it?**

It is designed to catch it. The `/ai-governance-legal:customize` skill in Anthropic's claude-for-legal repository instructs Claude to flag the tension when a change would leave the practice profile internally inconsistent, and to ask which setting you want. Two examples appear in the skill. One pairs an aggressive risk posture with an escalation rule of "everything goes to the GC" (general counsel). The other pairs "EU AI Act in scope" with "no systems flagged for the EU". In each case the choice between the conflicting settings is put to you.